Gabriel, an account manager at a print shop, wants a colleague to follow a customer's ticket while he is away and to stop following it when he returns. The developer helping him is unsure what to send in each request.

Followers of an issue are called watchers in Jira Cloud, and `/rest/api/3/issue/{keyOrId}/watchers` supports GET, POST and DELETE. The `jira-api` skill in Anthropic's anthropics/claude-tag-plugins repository notes that adding and removing pass the user differently. The POST body is a bare JSON string containing the `accountId`, the user's identifier, with no object around it. DELETE has no body, and the user goes in the `?accountId=...` query parameter.

```
POST /rest/api/3/issue/PROJ-1/watchers
"<accountId>"

DELETE /rest/api/3/issue/PROJ-1/watchers?accountId=...
```

A GET on the same path lets the developer check the issue's watchers.